**Audit checklist: unattended and remote work in Claude Enterprise custom roles**

Run through this list for each role in Organization settings > Roles. It concerns members whose role is set to "Custom."

- [ ] **Know what Scheduled tasks covers.** This capability, previously called Routines, lets members create scheduled and webhook-triggered routines in which Claude Code runs autonomously in the cloud. Switching it off has two further effects: scheduled tasks for Cowork in the cloud stop being available, and so do scheduled routines in the new unified Claude experience, which combines chat and Cowork.
- [ ] **Check for capabilities that were turned on for you.** If your organization has Computer access or Routines on, each custom role containing Chat, Claude Code, Cowork, Chat and Cowork unified, or Claude in Chrome has that capability enabled so users' access doesn't change. "All capabilities" and "All generally available" roles include both automatically. The controls are under Remote sessions on the role's Capabilities tab.
- [ ] **Look for a deprecation date.** If your organization has one for the separate chat and Cowork experience, it is in the email sent to admins. Afterward, Cowork, Cowork in the cloud, and Chat and Cowork unified are no longer separate capabilities. Chat in any role gives a member unified Claude and its agentic capabilities, even if Chat and Cowork unified or Code execution and file creation was off.
- [ ] **Pick the control for after that date.** Roles can still limit scheduled tasks, Computer access, connectors, and Claude in Chrome. To keep a member off unified Claude, remove Chat from every custom role that they hold, which ends their chat access completely.